The Rally MCP plugin (rally-mcp) in the Claude marketplace connects Rally to an agentic recruitment workflow. According to its listing, all access through Rally's MCP server respects the user's existing Rally permissions. The listing puts it this way: "your assistant sees only what your account is authorized to view." The user's own Rally account therefore sets the limit on what the assistant can see.